A wedding planning platform has hired a contractor to manage, from Python, which tools Claude gets in each Slack channel. On day one he needs to know whether the company qualifies and where the calls live in the SDK.

The relevant product is the Claude Tag API, which manages Bundles: named sets of access that Claude can use in Slack. It's in beta, its beta header is `experimental-claude-tag-2026-10-21`, and it's available to Claude Enterprise organizations only, so the contractor confirms that status first.

In the Python SDK, he creates a client with `anthropic.Anthropic()` and finds the Bundle methods under `client.beta.organization.claude_tag.bundles`. With an Enterprise Admin API key in `ANTHROPIC_API_KEY` that has the `read:claude_tag` scope, a first read looks like this:

```python
client = anthropic.Anthropic()

bundles = client.beta.organization.claude_tag.bundles.list()

for bundle in bundles:
    print(f"{bundle.id}: {bundle.display_name}")
```